Identical system prompt text does not guarantee that user requests will hit a pre-warmed cache entry on the Claude API. Imagine a startup script that warms the cache with `max_tokens: 0` at one effort level while production requests run at another. Certain request settings are rendered into the prompt, so the script can leave behind an entry that production never reads. The settings to keep the same across pre-warm and follow-up requests are the thinking configuration and `output_config.effort`.